In multiagent orchestration, a public beta feature of Claude Managed Agents announced on May 6, 2026, specialist agents take on the pieces of a job that a lead agent hands them. The specialists work in parallel, and they do so on a shared filesystem. Developers can trace which agent did what in the Claude Console.